**Where does `/v2` go in the `option` import for the Anthropic Go SDK?** I'm moving to Claude API version `2026-10-21` and guessed it belongs at the very end of the path.

It goes right after the module name, before the package name. Go SDK 2.0.0, the first version to use `2026-10-21`, has the module path `github.com/anthropics/anthropic-sdk-go/v2`, because a new major version of a Go module has a new import path. Every import of the SDK and of its packages must start with that path:

```text
github.com/anthropics/anthropic-sdk-go         ->  github.com/anthropics/anthropic-sdk-go/v2
github.com/anthropics/anthropic-sdk-go/option  ->  github.com/anthropics/anthropic-sdk-go/v2/option
```

Once the imports are changed, fetch the new module:

```bash
go get github.com/anthropics/anthropic-sdk-go/v2
```